# Questions and answers: `claude import` on cloud platforms and gateways

**My team uses Claude Code through Amazon Bedrock. Why does `claude import` refuse to run?**
Claude Code enables the `claude import` command through a feature flag, an on-or-off value that it fetches from Anthropic and keeps in a cache on disk. Sessions that go through Amazon Bedrock don't fetch feature flags, so the command stays unavailable.

**What does the failure look like?**
With the cached value off, the command exits with code 1 and shows this text:

```text
`claude import` is not yet available in this build. Run `claude` and use /mcp or edit ~/.claude/settings.json directly.
```

**Which other routes have the same limit?**
Google Cloud's Agent Platform, Microsoft Foundry, Claude Platform on AWS, and a Claude apps gateway. Claude Code skips feature-flag fetching in all of these sessions.

**How do I bring my configuration over without the command?**
Build it yourself. Register each MCP server with `claude mcp add`. Then create the `CLAUDE.md` files, the skills and commands, and the subagents that you want to keep.

**The message mentions `~/.claude/settings.json`. Should my MCP servers go there?**
No. Claude Code doesn't read MCP servers from `~/.claude/settings.json`. Among the kinds of configuration that `claude import` carries, the permission mode is the only one that file holds, so use `claude mcp add` for servers.